`stop_reason`, `model_usage` and `pre_compaction_tokens` are payload fields that give three Claude Managed Agents events more content than a bare status change. `stop_reason` belongs to `session.status_idle` and explains why the session stopped and what action the user must take. `model_usage` belongs to `span.model_request_end` and serves cost tracking and efficiency analysis. `pre_compaction_tokens` belongs to `agent.thread_context_compacted` and indicates how much history was squeezed when it was summarized.